Sending 0, or a number larger than the current checkpoint's tree size, gets a `400` when you request a consistency proof from the beta Access Transparency transparency log. With a latest tree size of 1207, for example, the Compliance API accepts 1 through 1207 and rejects 1208. The value being checked is `from`, the required integer parameter of `GET /v1/compliance/transparency_log/consistency`. Beside it the endpoint takes one optional string, `organization_id`.